A scheduling product for physical therapists tracks treatment rooms that one clinic rents from another clinic, which in turn rents from the building's owner. The prompt asks Claude for "landlord, tenant and rent," so summaries leave out the building owner and the deposit.

A sublease has three parties, and the example Python list of details for Claude to extract names all of them: the sublessor (here the clinic renting out the room), the sublessee (the clinic taking it) and the original lessor (the building owner). Its term-and-rent item has four parts: start date, end date, monthly rent and security deposit. These are the first and third entries of that six-item list:

```python
details_to_extract = [
    "Parties involved (sublessor, sublessee, and original lessor)",
    "Term and rent (start date, end date, monthly rent, and security deposit)",
]
```

The developer replaces the vague phrase in the prompt with these two lines.